IT departments tend to agree to schedule a report much more readily than to hand out credentials. That is why a request for a scheduled export, Tier 7 on a seven-rung access ladder, usually gets a project moving again after a customer's IT has declined all access. The build should not simply sit idle, and a named escalation path is needed. This guidance comes from the `custom-connector` skill in Anthropic's Claude for Manufacturing plugin, which describes the refusal as a common case.